A new message in a remote session leaves the last update time of a coordinated project unchanged in the Claude Compliance API. Coordinated here means that `is_coordinated` is true, so the project holds remote sessions instead of chats. In that case only a change to the project's own record advances the timestamp. The date-time field that follows this rule in the project details is `updated_at`.